Faster onboarding, stronger security and room to innovate without regulatory friction are the benefits that an Anthropic customer case study states for Parcha's bank and fintech clients. Months of custom development for a compliance process gave way to rapid deployment using configurations specific to each institution, and the company became able to serve a wider range of customer types with more self-service. The case study presents these results as following Parcha's adoption of the Claude Agent SDK.